# Code review: a shared headers helper for Claude Desktop on 3P

In Claude Desktop on 3P, a `managedMcpServers` entry can name a `headersHelper`, a script whose stdout is the auth header as a JSON object. It runs before each request, and the result is cached for `headersHelperTtlSec` seconds. A teammate submitted this setting and script for a web search entry, where `get-key` is an in-house tool:

```json
"headersHelperArgs": ["prod", "vault-password-123"]
```

```sh
#!/bin/sh
key=$(get-key $CLAUDE_CODE_MCP_SERVER_NAME $1 $2)
printf '{"x-api-key": "%s"}\n' "$key"
```

**The password must leave the arguments.** Values in `headersHelperArgs` show up in the app log, and other processes on the device can see them. Each array item is one argument, passed in order. None may be empty or contain a double quote, a percent sign or a control character.

**The server name is handled unsafely.** `CLAUDE_CODE_MCP_SERVER_NAME` normally holds the entry's `name`, which is what lets one script serve several servers. Put it in double quotes, compare it with the names you expect, and never hand it to another command.

**Nothing checks for missing arguments.** An app version that does not know `headersHelperArgs` passes none, and the same happens when the field is unset. The script should fail when an argument it needs is absent.

The revised script takes `["prod"]` as its only argument:

```sh
#!/bin/sh
[ -n "$1" ] || exit 1
case "$CLAUDE_CODE_MCP_SERVER_NAME" in
  exa-search)   header="x-api-key"; id="exa" ;;
  brave-search) header="X-Subscription-Token"; id="brave" ;;
  *) exit 1 ;;
esac
key=$(get-key "$id" "$1") || exit 1
printf '{"%s": "%s"}\n' "$header" "$key"
```